A freelance illustrator has traded crypto on and off for a while and has lost track of what she holds and which orders are still open. She would like Claude to look over her account, and she asks whether connecting it could move her money.

For accounts on the Gemini digital-asset exchange, the Gemini MCP plugin addresses both points. It adds account-level insight by giving Claude access to the user's own Gemini trading data, including balances, positions, open and historical orders, account summaries and trades. That access is read-only. The plugin's listing in the Claude plugin marketplace on claude.com calls the access secure and states: "The server never stores your credentials or moves funds." With the plugin added to Claude, the illustrator can ask in natural language about her balances and open orders, and by the listing's account her funds are not moved.